**Do I need my own buffer in front of a Claude Managed Agents session so that three follow-up instructions don't collide? I've always done strict request, reply, request.**

Usually not. A session accepts events while it is `running` or `idle`, queues them and processes them in order, so the three instructions can go out without waiting for replies.

Two states are exceptions, and both accept only settle events. The first is a session waiting on your client (`stop_reason: requires_action`), where a `user.message` returns a 400 unless the session has async tools. The second is a session paused at its budget (`budget_reached`), which resumes when you change or remove the budget. Your client should hold ordinary messages in those cases.